**Q: In the claude-for-manufacturing register sample, `previous_fix_held` is null. That basically means nothing failed, so it's as good as true, right?**

It isn't. The quality register record contract in the claude-for-manufacturing plugin states that null is not the same as `true`. Its worked example uses sample data for nonconformance report `NCR-2026-0141`, shown after the `ncr-writeup` skill and then the `root-cause-capa` skill have written the row:

```yaml
recurrence: first_occurrence
prior_ncr_refs: []
previous_fix_held: null
```

Here the field is null because there was no prior record, which means there is no fix to have held. The contract also uses null when there is no searchable history, and says the value is never read as true.